The managed-network vendor for a chain of bowling alleys offers to forward a public port so Claude can reach the lane-scheduling MCP (Model Context Protocol) server. The developer wants to reply with the precise rule that is actually required.

For MCP tunnels on Claude Platform, in research preview and available by request, no port forward is needed. cloudflared, Cloudflare's open-source tunnel connector, runs inside the network and dials out to the tunnel edge, a set of Cloudflare edge servers. It has no relation to a Managed Agent. The egress rule covers:

- IPv4: `198.41.192.0/19`
- IPv6: `2606:4700:a0::/44`
- Port 7844, over both TCP and UDP

The firewall sees only this outgoing traffic for the tunnel, and no inbound port is opened. The developer declines the port forward and asks for the egress allowance.